**Switching on only two tools out of many**

Hannah builds a shop-floor helper for a furniture retailer. The inventory MCP (Model Context Protocol) server offers many tools, but staff only need to check stock and find a branch. She wants everything else off without listing it all.

An `mcp_toolset` in the Claude beta Messages API has two fields for this. `default_config` is the default configuration applied to all tools from the server, and `configs` is a map of overrides keyed by tool name. Both accept the optional booleans `enabled` and `defer_loading`.

```json
{
  "type": "mcp_toolset",
  "mcp_server_name": "inventory",
  "default_config": {"enabled": false},
  "configs": {
    "check_stock": {"enabled": true},
    "find_branch": {"enabled": true}
  }
}
```

The default disables the server's tools as a group, and the two overrides enable the ones her staff use. She could set `defer_loading` at either level in the same way.